Chat works and the organization has web search turned on in Claude for Government, but one Claude Desktop user doesn't have it. Under **Plugins > Connectors** (earlier versions use **Customize > Connectors**), **Web Search** is listed as not connected, and pressing **Connect** doesn't succeed. Allowing the Claude for Government host on the network doesn't rule out a block here. The app's HTTPS connection to web search on that host can be stopped by a firewall or secure web gateway with application-level filtering, which may label it Model Context Protocol (MCP) traffic.